Anthropic's guide on scaling agentic coding argues that success "isn't just about choosing the right tool." It holds that success comes from thoughtfully orchestrating changes in four areas: workflows, team dynamics, skill development and the way engineering success is measured. Anthropic says it identified the critical factors that separate thriving agentic engineering cultures from struggling ones by working with engineering teams across various industries and company sizes.